**Q: I've supervised clinic students for years through case rounds and one-on-ones, and a formal approval queue strikes me as heavy-handed. Am I right that the claude-for-legal clinic plugin doesn't treat the queue as the one proper way to supervise?**

You are right. The supervisor-review-queue skill in Claude for Law School Clinics (`legal-clinic`) calls the use of a formal review workflow "genuinely an open question for clinic adoption." By its account, the answer depends on the students' experience level, the caseload and how the professor already runs supervision.

The skill describes two camps. Some clinics want a formal gate in which the student drafts, the professor reviews and the output is released. Others find that too prescriptive and supervise through case rounds and one-on-ones. The professor chooses at setup and can change the choice later.